Claude Startups, Anthropic's program for founders building on Claude, offers members up to $7,000 in Claude products and credits, according to the October 6, 2026 announcement. The figure assumes one year of Claude Team with five Premium seats at $100 per seat per month, billed annually ($6,000), plus a one-time credit of $1,000. Actual value depends on the number and type of seats, and the credits are subject to Anthropic's Supplemental Credit Terms.